**Finding models, styles, commands and old sessions in Claude Code for VS Code**

Several tasks got new controls in the VS Code extension when Claude Code 2.1.257 shipped on September 1, 2026. Switching model or effort started from the footer's model pill, whose picker offered an Effort row and a "More models" page. Choosing an output style, even a custom one, happened in the command menu. Filtering and running slash commands took place in the "Slash commands" dialog rather than an inline list. Putting a session away became reversible through Unarchive in the collapsible "Archived sessions" group, because "Delete session" had become "Archive session".